Suppose a user says "I want Sora 2 for the audio quality" on a single-shot brief of 12 seconds or less, so that more than one model could do the job. The QuickDesign skill's UGC video pipeline forbids a silent choice here. The user is shown the options with `seedance-2.0-r2v` at the top, labeled `(Recommended)`, and `seedance-2.0-i2v` appears only if the user brought it up. The agent puts this choice to the user through the `AskUserQuestion` tool.